# Questions and answers: language models, search and code at You.com

**When did You.com first put a language model into search?**
In 2021. Anthropic's customer story on You.com says the company was the first to integrate large language models (LLMs) into a search context, and that it began with developers, generating code in response to their queries.

**What changed in December 2022?**
That month, by the same account, You.com became the first to connect an LLM to live web access. The result was answers that were up to date and verifiable, with citations attached.

**Does You.com still serve developers?**
As of the story, yes. Its coding assistance feature is powered by Claude and covers three kinds of help: code generation, debugging, and explanations of complex algorithms.

**How does a user supply material?**
You.com's interface accepts uploaded files as well as searches. The user gets back a synthesized response drawn from multiple sources.

**Why did You.com pick Claude?**
The company cited Claude's advanced reasoning, its ability to handle complex tasks and its natural tone when selecting it as a key AI model for the platform. You.com also found Claude well-suited to productivity applications and to deep research that calls for analyzing large amounts of information. These are You.com's findings, and the story does not tie them to a named Claude model version.